**The `display_report` input**

Setting `display_report: "true"` under `with:` in a Claude Code GitHub Action step makes Claude's report appear in the run's summary. Two cautions go with it. Add it only if you trust everyone who writes the commits and issues that Claude reads. Also, the report is readable by anyone who can view the run.

```yaml
- uses: anthropics/claude-code-action@v1
  with:
    anthropic_api_key: ${{ secrets.ANTHROPIC_API_KEY }}
    prompt: "Generate a summary of yesterday's commits and open issues in ${{ github.repository }}"
    display_report: "true"
```